A bar tutor named Rosalind has a student who checks the answer key, sighs and moves on without learning why he missed. She is looking for practice between their meetings that gives reasons, especially where his state's rule differs from the general one.

The `bar-prep-questions` skill in the law-student plugin of Anthropic's claude-for-legal repository tells Claude to do two things after each answer: explain why it was right or wrong, and track patterns in the misses. The explanation follows correct answers as well as incorrect ones. The skill adds a rule for divergence. Where the UBE/majority rule, meaning the rule on the Uniform Bar Exam or in most jurisdictions, differs from the rule in the student's jurisdiction, Claude is to explain the split explicitly in the answer. The skill's reasoning is that rules that are "correct" on one exam are "wrong" on another.